**Q: Do async tools in Claude Managed Agents cover only my custom tools, or MCP and built-in ones too? And what actually invokes them?**

All three kinds are covered: calls to built-in tools, MCP tools and custom tools can each run while the agent continues with other work.

What invokes them is a script. Once a session has async tools on, the agent can no longer call any of those tools directly. It writes short scripts that make the calls, and Anthropic's servers execute those scripts. Async tools are in beta on select models, need the beta header `managed-agents-2026-04-01`, and are turned on per session at creation.